**Logging declined calls to Claude Fable 5.2**

An application that wants to count declined requests, and group them by cause, needs two pieces of information from each Claude API response: whether a decline happened and what kind it was. On Claude Fable 5.2, where safety classifiers can turn a request down, the first answer comes from checking for `stop_reason: "refusal"`. The second comes from reading `stop_details.category`, the field that holds the name of the refusal category.